Context editing, compaction and memory do not exclude one another, and many long-running agents on the Claude API use all three. Each covers its own job. Context editing prunes stale turns by clearing old tool results and thinking blocks. Compaction summarizes earlier context when the conversation is near the context window limit. Memory provides cross-session persistence through files that Claude reads and writes in a memory directory.